**A marketplace of legal plugins, edited mostly as prompts**

Twelve first-party plugins, one vendor plugin and five managed-agent cookbooks make up Anthropic's Claude Code plugin marketplace for legal work. The first-party set includes `privacy-legal` and `commercial-legal`, and the single vendor entry is CoCounsel. A contributor usually changes skills, agents, hooks, plugin metadata or cookbook configuration and seldom writes application code, as the root CLAUDE.md points out. The repository that holds all of this on GitHub is `anthropics/claude-for-legal`.